**Q: Which tools does the Zendesk MCP Bridge plugin list for working with individual tickets? I'd also like to know whether there's anything for users or incidents.**

The Claude marketplace listing for Zendesk MCP Bridge shows three tools that carry the `C_tickets_` prefix. Going by their names, they create a ticket, fetch a ticket by its ID, and update a ticket:

```
C_tickets_createTicket
C_tickets_getTicketById
C_tickets_updateTicket
```

Users and incidents each have one tool in the list. The first is named for getting a user by ID, and the second for listing active incidents:

```
C_users_getUserById
C_incidents_list_active_incidents
```

Naming style varies: the ticket and user tools end in camel case, while the incident tool uses underscores throughout.